**Q:** I added the advisor tool to my Go project and started writing the code that sends its output back to Claude. What should go in the `tool_result`?

**A:** Nothing, because you don't send one. The advisor tool on the Claude API is a server-side tool, which means it executes on the server side rather than in your application. It has no `tool_result` round-trip from the client, so you can delete that code. Your part is declaring the tool and naming the advisor model in it; the request's top-level model acts as the executor. The tool is in beta, so in the Go SDK you call `client.Beta.Messages.New` and pass `anthropic.AnthropicBetaAdvisorTool2026_03_01` in `Betas`. The advisor model must be greater than or equal to the executor model, or the request returns 400.